During code review on a pet-adoption site's profile writer, someone spots a helper that drops any credential it receives into `x-api-key`. Some callers hand it a Developer API key, and newer ones hand it an access token.

That helper is wrong for the newer callers. On the Claude API, access tokens don't go in `x-api-key`. That header takes only a Developer API key, and it is a legacy fallback for `Authorization`.

The fix is to use the one header that accepts both kinds of credential:

```http
Authorization: Bearer <token>
```

Here `<token>` is either an access token or a Developer API key. A Developer API key would also work in `x-api-key`, so older callers that send it that way can stay as they are. `Authorization` is required on direct HTTP requests that call Claude, and it can be left out only when `x-api-key` is set.